The canvas-design skill in Anthropic's anthropics/skills GitHub repository is a set of instructions for having Claude make posters, art and other static pieces. It first has Claude write a design philosophy, a description of an aesthetic movement that is later expressed visually. The skill lists six essential principles for that philosophy: visual philosophy, minimal text, spatial expression, artistic freedom, pure design and expert craftsmanship.